Knowing what advertising brings in and what it wastes is one job Claude's Small Business plugin covers on Pro, Max, Ultra, Team and Enterprise plans. Claude reports both, proposes adjustments, and applies them only after the user agrees. TikTok Ads, Canva, HubSpot, Intuit QuickBooks, Shopify and Square are the default tools, while any other ad platform goes through the build-connector skill, which links tools lacking an official connector. The skill doing this ad work is ad-manager.